**Reading documents with Claude's vision**

Claude can read unstructured text and information inside images and PDFs and turn it into structured text. The Claude Cookbook recipe "How to transcribe documents with Claude", published March 3, 2024, demonstrates this with the Anthropic Python SDK and the model `claude-opus-5-5`. Each worked example sends one image together with a short written instruction.

Traditional OCR (optical character recognition) systems are the natural comparison. Claude's advantage over them comes from its reasoning, which lets you state exactly which part of a document you want. One example uses a Stack Overflow screenshot and the instruction "Transcribe the code in the answer. Only output the code." The reply held only the answer's code, a short Python snippet beginning with `import os` and `import base64`.

Copying text out is only one possible job. In document QA (question answering), you ask something specific about the information a document contains. The recipe sent an image of a page with the question "Which is the most critical issue for live rep support?" The recorded `claude-opus-5-5` answer named Product Quality/Liability Issues and based that on the hierarchy-of-importance pyramid for Live Rep Support shown in the image.

Changing the shape of the information is another job. An org chart image went in with the prompt "Turn this org chart into JSON indicating who reports to who. Only output the JSON and nothing else." What came back was nested JSON built from `name`, `title` and `directReports` fields, with a president at the top, three vice presidents below, and two managers under each vice president.